An app can know which tool Claude has chosen before any of that tool's input has been received, provided the Messages API response is streamed. The name is delivered at the start of the call, and the input trails behind it in fragments. That order, name first and then input in pieces, is how a streamed tool call (a content block of type `tool_use`) is sent, and it lets the screen say what is happening early. The September 2026 Claude Academy example used Claude Sonnet 5 (`claude-sonnet-5`); newer models may give different results.